"I pushed the fix ten minutes ago, so why is it still using the old subtitle rules?" The question comes from a developer of a video captioning tool whose agent session has been open since morning. Her rules are a repository skill in Claude Managed Agents (beta): a folder at `.claude/skills/<skill-name>/SKILL.md` in a repository mounted through the `github_repository` resource.

The scan for these skills runs once, when the session starts, and commits pushed mid-session are not picked up. To load the updated skill, she starts a new session, which in Python means calling `client.beta.sessions.create` again with the same resource. The new session scans the checked-out state, so her commit has to be on the branch named in `checkout`, or on the default branch when `checkout` isn't set. If `checkout` pins an older commit, it needs updating too. Repository discovery runs in cloud sandboxes.